**A waiting session shows as working**

While a Claude Code session waits on background commands, monitors or MCP tasks, its reported status is now "working" and no longer "done". Those three kinds of activity are also listed in the report itself. The reports in question follow the Program Status Protocol (OSC 7501), and the improvement arrived in Claude Code 2.1.326.